At a city library's online author evening, the moderator likes to bring a reader "on stage" for a few minutes and then send them back to the audience. Nadia, who built the library's embedded Zoom webinar page, needs it to react to both moves.

A Zoom webinar has hosts, panelists and attendees, and the Zoom Meeting Web SDK has two webinar-specific events for changes between the last two roles. `webinar-invite` fires when an attendee is invited to become a panelist. `webinar-depromote` fires when someone is demoted from panelist to attendee. The Meeting SDK webinars reference in the Zoom plugin of anthropics/knowledge-work-plugins lists them this way:

```javascript
client.on('webinar-invite', (payload) => {
  // Attendee invited to become panelist
});

client.on('webinar-depromote', (payload) => {
  // Demoted from panelist to attendee
});
```

Nadia puts her invitation handling in the first callback and her return-to-audience handling in the second.